**Custom-scope access tokens in the Claude Office add-in**

Access tokens for a custom scope cannot come from the default Entra app; the customer's own Entra app has to issue them. An admin configuring the Claude Office add-in with `entra_scope` therefore needs to supply `graph_client_id` alongside it. Leaving the second one out is refused by the build script, and according to the debug command in Anthropic's claude-for-msft-365-install plugin it produces the error `entra_scope requires graph_client_id`.